**Case study: a stock-reconciliation agent and two unrelated complaints**

A furniture retailer built an agent on the Messages API with Claude Opus 5.6 (`claude-opus-5-6`). The agent compared shelf counts against purchase records by calling lookup tools, and it ran with thinking, the stage where Claude reasons before it answers.

The engineers first pictured thinking as a single planning burst at the top of the response. With tools it reaches further. Claude can also think after each tool result, a behavior named interleaved thinking, so a surprising count could be weighed before the next lookup. In that reasoning Claude restates the problem, tries approaches, checks the results and discards paths that don't hold up, and the final report is written from this work.

Two complaints arrived. Store managers said that long runs gave them no idea what was happening. An analyst said that the agent never accounted for a supplier's recall.

The team compared both with the four recognized reasons to adjust thinking: wanting to see how Claude reached an answer, shallow answers to hard questions, paying for more reasoning than routine requests need, and users who can't follow a long agent task. The managers' complaint matched the fourth reason, so it became a thinking task.

The analyst's complaint matched none. The recall notice sat in an inbox that no tool could read, and it was absent from the prompt. Thinking supplies room to reason and no additional facts: Claude works from the prompt, tool results and its training. The team fixed this by adding the notice to the prompt.